An attorney handles hiring projects for several clients and needs each one's files kept apart. The `international-expansion` skill in the employment-legal plugin of Anthropic's claude-for-legal repository handles this through matter workspaces. Claude is told to check `## Matter workspaces` in the practice-level CLAUDE.md. When `Enabled` is `✗`, the default for in-house users, practice-level context is used and the matter machinery stays invisible.

If workspaces are enabled and no matter is active, Claude is to ask which matter the work is for. The attorney can say `practice-level` or run:

```
/employment-legal:matter-workspace switch <slug>
```

Claude then loads the active matter's `matter.md` and writes outputs to:

```
~/.claude/plugins/config/claude-for-legal/employment-legal/matters/<matter-slug>/
```

Another matter's files are never to be read unless `Cross-matter context` is `on`.